An adjustment schedule is required by Step 2.4 of the datapack-builder skill, which belongs to the investment-banking plugin in Anthropic's financial-services repository. For every normalization, the schedule documents what was adjusted and why, cites where the data came from, quantifies the dollar impact by year, assesses recurrence risk, and shows the calculation from reported to adjusted figures. The form of citation varies: page numbers for documents, URLs for web sources, and server references for MCP data.